A backend developer reviewed a colleague's pull request, accepted one of the automated fixes offered inline, and then approved. The pull request still says it needs a person, and she can't see why.

In Anthropic's pr-review-crew quickstart, the check `review-crew / people` counts a person only when three things hold: they have write access, they wrote none of the pull request's commits, and their latest review approves the current head, which is the newest commit. Accepting one of the crew's suggested changes counts as committing to the pull request, so her approval no longer counts. Her colleague can't fill the gap, because whoever opened the pull request never counts. They need an approval of the current head from someone else with write access who has no commits in it.